A warehouse dispatch assistant needs a short note about the current dock queue as a long chat with a shift lead goes on. The developer wants to add it without losing the prompt cache, which lets a request read already processed tokens cheaply.

Two placements on the Claude Messages API preserve that cache: a mid-conversation system message, or a status line at the end of the newest user turn. Anthropic tried both in October 2026 on Claude Fable 5.1, Claude Opus 5.5, Claude Sonnet 5.5, and Claude Haiku 5.5, with the 5-minute cache, automatic caching, and no tools. With 25 tokens added in either place, the request read all 101,000 cached tokens and wrote only the new text. The dock note can go in either spot, and the system prompt stays untouched.